**I committed `.claude/settings.json` with allow rules, deny rules and a hook. Everything is live for my teammates the moment they pull, right?**

Only partly. In Claude Code, `.claude/settings.json` and the hooks inside it belong to the repo, so after you commit the file it covers everyone working there. The pieces switch on at different times, though:

* `deny` rules take effect immediately.
* `allow` rules stay inactive for a person until they accept the trust dialog for that folder.
* Hooks, which run your command or check at fixed points in Claude's loop, start running on someone's machine when workspace trust permits it.

If a colleague says your `allow` rules aren't working, check whether they have accepted the folder's trust dialog.